"A guide to the anatomy of effective commerce agents" is an Anthropic article on the Claude Platform, written by Ali Shazal and Matthew Koen and dated September 2, 2026. Its intended readers are engineers and engineering leaders building commerce agents or other consumer-facing agents. The article has three parts. Part 1 covers architecture, which the authors describe as something a team decides once. Part 2 covers latency and cost. Part 3 covers production: memory, safety, evals, and scaling the work across an organization.